After a `Release verification failed for Claude Code` error with a reason beginning `sidecar_fetch_`, a platform engineer reruns the command as advised. Several lines scroll by, and she wants to know for certain whether the second try worked.

Each Claude Code command has its own sign of success. For `claude update`, she looks for a line whose ending is `to version <new version>`, with the new version number in that spot. For `claude install`, the confirmation is this line:

```text
Claude Code successfully installed!
```

She had run `claude update`, so the `to version` ending is the one that matters for her. If the verification message comes back instead, she should report the problem and include the message in full.